**How do I label Agent SDK telemetry with my agent's name, version and environment?**

Set `OTEL_SERVICE_NAME` and `OTEL_RESOURCE_ATTRIBUTES` next to your exporter configuration. In the Claude Agent SDK for Python:

```python
options = ClaudeAgentOptions(
    env={
        # ... your exporter configuration ...
        "OTEL_SERVICE_NAME": "support-triage-agent",
        "OTEL_RESOURCE_ATTRIBUTES": "service.version=1.4.0,deployment.environment=production",
    },
)
```

In TypeScript, `env` replaces the inherited environment, so spread `process.env` first:

```typescript
const options = {
  env: {
    ...process.env,
    // ... your exporter configuration ...
    OTEL_SERVICE_NAME: "support-triage-agent",
    OTEL_RESOURCE_ATTRIBUTES:
      "service.version=1.4.0,deployment.environment=production",
  },
};
```

The values become OpenTelemetry resource attributes on every span, metric and event the agent emits. Without the override, the Claude Code CLI that the SDK runs reports `service.name` as `claude-code`.